**Where the identity token is added to a Claude Tag gateway request**

Every request from Claude Tag to your gateway, the service you operate in front of internal systems, arrives with a signed identity token. That token isn't attached inside the sandbox. It is put on the request at the network boundary, on the outside, and the part of Claude Tag that does this is called Agent Proxy.